**Marking a tool as read-only, non-destructive, idempotent and open-world**

A search tool that only looks up existing users can declare that character when it is registered. The sample in the mcp-builder Node/TypeScript guide, from the anthropics/skills repository and written for v1 of `@modelcontextprotocol/sdk`, flags its user search as read-only, not destructive, idempotent and open-world. These four flags are named `readOnlyHint`, `destructiveHint`, `idempotentHint` and `openWorldHint`, and they go in the config's `annotations` object.

```typescript
annotations: { readOnlyHint: true, destructiveHint: false, idempotentHint: true, openWorldHint: true }
```